**Q: Am I right that once a Slack channel has a Claude Tag reply mode saved, there's no way to blank it out again?**

Yes. According to the `anthropic_beta_claude_tag_slack_workspace` schema in the Anthropic Terraform provider, `reply_mode`, the setting for how Claude takes part in a channel, can be changed once stored but never cleared. Null does not clear it. Sent to a channel that stores no reply mode, null changes nothing, and sent to a channel that does store one, null is refused.

To return to Claude's default behavior, a caller sends `automatic`. The other modes that a channel can be changed to are `mention_only`, `always_awake` and `thread`.